A security analyst keeps several status mods running in Claude Code. After adding one more, she sees a message that seems to contradict her screen:

```text
hooks: ui.render (AbovePrompt) refused: a row past the limits of the band; nothing was drawn
```

Some rows are plainly still visible above her prompt. The message and the screen are both behaving as expected. The line appears when the rows that mods draw above the prompt, in the area called the band, don't fit its limits together. Although it ends with `nothing was drawn`, Claude Code still draws the rows that fit.

The leading `hooks` tells her that more than one loaded mod has a `ui.render` hook for `AbovePrompt`, so each one's tree needs checking. To bring the total down, those hooks must return smaller trees, which she can ask the mods' authors to arrange.